Claude Dashboards and Claude Motion are both off by default on Enterprise plans, according to Anthropic's beta announcement of October 8, 2026. An Enterprise admin enables them by going to Organization settings > Artifacts. The first feature builds dashboards that stay current with data, and the second makes animated explainers as editable code.